**Q: I wrote a long, careful description for my skill. I assume Claude Code shows Claude all of it, whatever the length?**

Only up to a limit. In the skill listing that Claude sees each turn, Claude Code shows each skill's `description` and `when_to_use` text and cuts anything past a character cap. The `skillListingMaxDescChars` setting controls that cap. It takes a positive integer, defaults to `1536`, and can go in a user, project, local, or managed settings file.

```json
{
  "skillListingMaxDescChars": 2048
}
```

A higher number, as shown, keeps long descriptions intact and spends more context per turn. A lower number fits more skills under `skillListingBudgetFraction`, the separate setting that caps the entire listing at a share of the context window.